Why would the Model Context Protocol add a draft registration mechanism when a ratified one already existed? Developers kept running into implementation difficulties with the ratified option in MCP's open ecosystem, where clients often connect to servers they have never met. That option is Dynamic Client Registration, defined in RFC 7591, which requires servers to manage unbounded databases, handle expiration and trust self-asserted metadata. These difficulties drove SEP-991 (created 2025-07-07, status Final) to bring in OAuth Client ID Metadata Documents, where a client identifies itself with an HTTPS URL that hosts its JSON metadata.